A dashboard that shows which runs are open and how each one ended can be built from the session stream alone in Claude Managed Agents (beta). This Python SDK fragment, inside a `match event.type` block, prints an outcome:

```python
case "workflow_run.status_ended":
    open_runs.discard(event.workflow_run_id)
    print(f"Run {event.workflow_run_id} ended: {event.result.type}")
```

Neither this tracking nor a report of what the run cost requires the plan that the agent wrote. The dynamic workflow text can stay unread, which avoids the paid turn needed to have the agent print it.